In a monorepo at a travel company, the booking team keeps its own review policy in its subdirectory, and the root has another. Hana, a new developer there, wants to know which rules govern a file she just changed.

Claude Approvals decides in order, for each changed file. First it picks a policy file: the nearest enforcing one that covers the file and contains an applying rule with a `verdict` key. A rule applies when its `paths` match, its `mode` is `enforce`, and its `if` is true or absent. Next it uses the applying rules in that policy file, plus those marked `nested: inherit` in policy files higher up. Then each rule yields its own verdict or its first true `override`.

If the booking policy qualifies, a root rule without a `nested: inherit` or `nested: bypass` mark doesn't reach Hana's file. The pull request gets the strictest verdict across all changed files.